A company sells scheduling software to gyms. One morning a gym member emails the software vendor directly, asking for all her records, and the vendor's product counsel has to decide whether his company is the one that should answer.

The dsar-response skill in Anthropic's privacy-legal plugin, part of the claude-for-legal repository, raises this during its data-location step. For a B2B processor, the "data subject" (the person whose data is at issue) is usually the end user of the processor's customer. The skill therefore says to check whether the Data Subject Access Request (DSAR) is actually the customer's to handle rather than the processor's. It notes that many processor DPAs, the data processing agreements between the parties, say "forward DSARs to the controller." Counsel's next move is to see whether his agreement with the gym has such a term.